**Cost and token metrics in the Claude Code ROI Measurement Guide**

The Claude Code ROI Measurement Guide, a guide to return on investment published in anthropics/claude-code-monitoring-guide, names cost metrics and token usage among the key metrics it tracks. Its cost metrics are total spend, cost per session and cost by model. Under token usage it follows input/output tokens and cache efficiency.